# A scheduled run that stops or continues after a denied prompt

Whether an unattended scheduled run ends or keeps going after an ignored approval prompt depends on what the prompt was for. When it concerns a connector tool that the user marked as always needing approval, denial comes at 45 minutes and the rest of the run proceeds without the step. For other prompts, denial comes at about 48 minutes and ends the run. These limits belong to scheduled tasks in the Code tab of Claude Desktop on third-party (3P).